Productivity data, such as usage statistics, may be retained even when a Claude Code setup is otherwise under legacy zero data retention (Legacy ZDR). The setup qualifies in the first place when its API keys come from an organization governed by Anthropic's Commercial Terms of Service, called a Commercial organization, and not from a consumer Claude account or Claude Enterprise usage. The option that exempts productivity data from Legacy ZDR is metrics logging in Claude Code, and the exemption holds whenever it is enabled.